**Choosing a key to read a Plugin's sharing list**

Daniel is building an internal dashboard for a retail chain that shows who has been given each member-built Plugin. Before requesting a key from his administrator, he needs to know which kind will work. The List Plugin Shares endpoint of the Claude Plugins API, `GET /v1/organizations/plugins/{plugin_id}/shares`, accepts these credentials:

- an Admin API key with the `read:plugins` scope
- an Admin API key with the `read:org_audit` scope
- a Compliance Access Key with the `read:compliance_org_data` scope

The last option has a condition: `read:compliance_org_data` is accepted only while the Compliance API is enabled. Daniel asks for an Admin API key with `read:plugins` and sends it as `Authorization: Bearer` on each request. The retail chain is a Claude Enterprise organization, which is required, since the Plugins API is offered only to those.